# Worked example: tuning the MCP Inspector for a large server

A developer is testing a Streamable HTTP server that exposes long lists, changes them while running, and ships several hundred skills. She edits its entry in the MCP Inspector catalog:

```json
{
  "type": "streamable-http",
  "url": "https://api.example.com/mcp",
  "paginatedLists": true,
  "autoRefreshOnListChanged": true,
  "maxFetchRequests": 0,
  "skillCatalogMaxSkills": 512,
  "requestTimeout": 90000,
  "taskTtl": 300000,
  "roots": [{ "uri": "file:///Users/me/project", "name": "project" }]
}
```

**Lists.** `paginatedLists` makes the web client fetch one page at a time instead of gathering all pages on load. The setting is web only, so the terminal client (TUI) still loads each list in full. With `autoRefreshOnListChanged`, a `list_changed` notification refreshes the tools, resources and prompts lists, where otherwise it would only flag the indicator. Both default to `false`.

**Caps.** The server's Network log normally keeps `1000` HTTP requests, and `0` removes the limit. A skills verification run reads at most `256` skills by default, so she raises `skillCatalogMaxSkills`. She leaves `skillCatalogMaxBytes` at `67108864` (64 MiB across all skills). Both skill caps must be positive integers.

**Time.** Each request gets 90 seconds, since `requestTimeout` is in milliseconds. Tasks created with **Run as task** get a TTL of five minutes in place of the default `60000` ms. She omits `connectionTimeout`, accepting `30000` ms; `0` would disable it, and anything above `2147483647` would be clamped.

**Advertising.** The project folder is offered through the `roots` capability. She skips `advertisedExtensions`, the overrides keyed by extension id, and `elicitCapability` (`off`, `url`, `form` or the default `both`), which only the experimental `mcpdo` connection client reads.